The `usage` object of a Claude API response reports prompt caching activity in several fields, as in this example:

```json
{
  "usage": {
    "input_tokens": 2048,
    "cache_read_input_tokens": 1800,
    "cache_creation_input_tokens": 248,
    "output_tokens": 503,
    "cache_creation": {
      "ephemeral_5m_input_tokens": 148,
      "ephemeral_1h_input_tokens": 100
    }
  }
}
```

Here 1,800 tokens were read from the cache and 248 were written to it. The nested `cache_creation` object divides those writes by lifetime, 148 for 5 minutes and 100 for 1 hour, and its values always sum to `cache_creation_input_tokens`.